**Is there a log line showing that a registry SSH setting is missing from our bootstrap response in Claude Desktop?**

There is, starting with Claude Desktop 4.29.0. When the Windows registry sets `sshTransport` or `sshClientPath` and the bootstrap server's response leaves that key out, the app writes `the device profile sets` and the name of the key to `ssh.log`, which is in the Claude Desktop logs directory. Search the file for that phrase. A match matters because an available bootstrap response replaces both registry values even when it omits them, so the registry setting isn't in effect. Add the key to the response for Windows devices to correct it.